Gated, invitation-only and aimed at defensive cybersecurity work: these terms described a research preview in Anthropic's announcement of April 7, 2026. A developer without an invitation had no access to it at that point. The preview was offered as part of Project Glasswing, and it was called Claude Mythos Preview.